**Previously refused plugins that load in Claude Code 2.1.326**

Administrators were advised by Anthropic's changelog for Claude Code 2.1.326 to check the plugins they deploy. The reason is that some enabled plugins which Claude Code used to refuse began loading in that release, bringing their hooks and MCP servers along. The plugins concerned are those that had been turned away because of a malformed display field in `plugin.json`.